**Dropping a folder from a session, and what Claude can still reach**

A folder that isn't listed in a Claude Desktop Code tab session may remain accessible to Claude. A parent folder in the session, the `permissions.additionalDirectories` setting, and the Auto or Bypass permissions modes are examples of paths to it, whether the folder was taken out or never added. With that limit in mind, you can drop an added folder on v18.57950.1 or later: in the session details panel's **Environment** card, a right-click on its name offers **Remove folder**.